**Giving a Claude agent a new tool at turn 20 without losing its reasoning**

Suppose a coding agent on Claude Fable 5.1 has worked for twenty turns, replaying its `thinking` blocks to the Claude API each time, and now needs a deployment tool. Preserved thinking ties each block to the conversation that preceded it, and the *prefix check* tests that record on replay. The tools are part of what it compares.

**The approach that fails.** Inserting a plain tool into the tool list changes the set. The twenty turns of earlier thinking become invalid, and the break is reported with the pattern `tool_set_changed`. Deleting a plain tool that the agent no longer needs has the identical effect.

**The approach that holds.**

1. Settle each tool's name, description and `input_schema` before the first request, and treat that text as frozen until the conversation ends. This prevents `tool_schema_changed` breaks.
2. Change what is available by reference: add or withdraw tools that way instead of rewriting the list.
3. If the harness uses the `inline-tools-2026-09-15` beta, append a `tool_addition` carrying the new definition. Appending leaves everything earlier as it was. This form is available only under that beta.

**Two things that need no workaround.** A tool declared with `defer_loading: true` does not take part in the comparison until something references it; the exemption ends at that reference. Order is also free. A registry that emits the same tools alphabetically on one request and by category on the next passes the check, as long as the definitions themselves are unchanged.